Ingrid runs the tooling for a consultancy whose engineers use Claude Code with a GitHub MCP server. She is happy for Claude to open pull requests in most repositories, but a handful belong to one client and should be left alone. Removing the whole tool would punish everyone.

A permission rule in Claude Code can look at one input value of an MCP tool call and block only the calls that carry it. Ingrid adds a deny rule to a settings file in this form:

```
mcp__<server>__<tool>(param:value)
```

The first part names the server and the tool, and the parentheses hold the parameter name and the value to block. She checks versions across the team first, because parameter rules for MCP tools in settings files require Claude Code v2.1.352 or later.